**What does "grading with code" involve in practice?**

Someone on my team said we should grade our Claude eval with code. I pictured some special scoring framework. What is it really?

It is ordinary code. In the Claude Cookbook recipe "Building evals" (March 3, 2024), code-based grading means using standard code, mostly string matching and regular expressions, to grade the model's outputs. Two versions are common: checking for an exact match against an answer, and checking that the output string contains one or more key phrases. The recipe's exact-match grader in Python compares the output with the golden answer, which is the reference answer for that question:

```python
def grade_completion(output, golden_answer):
    return output == golden_answer
```

Many evaluations do not allow this style of grading.